The QuickDesign UGC video pipeline, which builds talking-avatar promo videos from several Seedance 2.0 reference-to-video segments, sets a ceiling on spoken script per segment. It warns against trying to fit more than 30 words into a single Seedance segment, because the pacing collapses to "chipmunk speed". The model's duration grid runs from 4 to 15 seconds, and the document equates about 30 words with 15 seconds at 2 words per second.